**A new token, an error, or a new connection: predicting which you'll get**

Three customers who go through approval a second time can produce three different results for your back end. One keeps the connection and brings a new access token, another produces `invalid_grant`, and the third ends up with a replaced connection. Two inputs settle it: the scopes already on the connection between the customer's Claude organization and your user profile, and the scopes just approved. In Linked billing, a beta feature of Claude Platform for billing Claude API requests to customers, this situation is called a customer approving again.